**Questions and answers about the search-strategy skill**

*Where is the skill defined?*
Its file is `enterprise-search/skills/search-strategy/SKILL.md` in Anthropic's GitHub repository anthropics/knowledge-work-plugins, and it is part of the enterprise-search plugin.

*What work does it cover?*
It covers query decomposition and multi-source search orchestration. In practice, the skill breaks natural language questions into targeted searches per source, translates them into source-specific syntax, ranks results by relevance, and handles ambiguity and fallback strategies.

*How many kinds of question does it recognize?*
There are seven query types, each with a sample question: Decision ("What did we decide about X?"), Status ("What's the status of Project Y?"), Document ("Where's the spec for Z?"), Person ("Who's working on X?"), Factual ("What's our policy on X?"), Temporal ("When did X happen?") and Exploratory ("What do we know about X?"). The type assigned to a question selects its search strategy.

*How does it look for the people on a project?*
A Person query searches task assignments, the authors of messages and the collaborators on documents.

*What happens with date questions and open-ended questions?*
Both are searched broadly, but along different dimensions. A Temporal query covers a broad date range and looks for timestamps, whereas an Exploratory query runs a broad search across all sources and synthesizes what comes back.

*What if a topic goes by several names?*
The skill tells Claude to generate multiple query variants when a topic might be referred to differently. In its example, a request about "Kubernetes setup" becomes four queries: "Kubernetes", "k8s", "cluster" and "container orchestration".